"Revenue grew at a 15% CAGR from 2021-2024" is an illustrative rewrite of the phrase "Strong growth", showing the rule that every claim in a Confidential Information Memorandum should rest on data. Alongside that rule come three others: use charts for competitive positioning, market size and financial trends; tell the story of why the business is attractive, defensible and positioned for growth; and keep the tone compelling, factual and professional without hyperbole. All four come from the drafting guidelines of cim-builder, a skill in the anthropics/financial-services Investment Banking plugin.